**How often do non-technical people get a working automation out of CodeWords on the first try?**

According to Anthropic's case study of CodeWords, Agemo's Claude-powered workflow automation platform, 92% of non-technical users successfully built a workflow in a single session. That figure had been 43% during the product's open beta. The study credited two things for the rise: Claude's intelligence, and the context systems that CodeWords surrounds Claude with to understand what a user wants to build. The measure concerns non-technical users specifically and success within one session, which the study also describes as the first-session success rate.